**Character, page and content block indices in Claude citations**

Location indices in Claude API citations mark where a cited passage sits inside a document, and each kind has its own convention. Character indices, used for plain text documents, are 0-indexed. Page numbers, used for PDFs, are 1-indexed. Content block indices, used for custom content documents (whose blocks get no further chunking), are 0-indexed into the `content` list that the document provided. All three ranges have an exclusive end, so the end value is not part of the cited range.